**A refused `$.theme.set` call sets nothing**

`$.theme.set` applies a Claude Code mod's theme in the Claude Desktop app's Code tab, and when it refuses a call, none of the theme is applied. A mod that adds `sound`, which versions before v2.1.329 reject, should retry without it. In this JavaScript, `sound` is the mod's sound object and `look` is the rest of the theme, here dark mode:

```javascript
const look = { overrideColorScheme: 'dark' }

export function register(on) {
  on('session.start', async ($, e, next) => {
    try {
      await $.theme.set({ ...look, sound })
    } catch (error) {
      $.ui.log(error.message)
      await $.theme.set(look)
    }
    return next(e)
  })
}
```